No beta header is required to list, inspect, delete or download files with the Claude Files API, because the feature is out of beta. A TypeScript project gets this header-free access by running `@anthropic-ai/sdk` at version 0.119.0 or newer. With that version installed, every one of these management calls goes through `client.files`, as this deletion shows:

```typescript
import Anthropic from "@anthropic-ai/sdk";

const client = new Anthropic();
await client.files.delete("file_011CNha8iCJcU1wXNR6q4V8w");
```